**I told Claude Sonnet 5 to add a docstring to `parse_row`, figuring it would take the hint and cover the other functions in the file too. It did only that one. Why?**

Claude Sonnet 5 reads prompts literally and explicitly, and this is especially true at lower effort levels. An instruction about one item isn't silently extended to other items, and the model doesn't infer requests that you never made. You named one function, so it documented one function.

When you want broad application, spell out the scope: "Add a docstring to every function in this file, not only `parse_row`." The same pattern works for documents, as in this line:

```text
Apply this formatting to every section, not just the first one
```